While trying Claude Code's agent teams, an experimental feature that is disabled by default, Hana planned to have two teammates both rework the same routing file. She assumed that each worker would get a private copy of the repository.

That assumption is wrong. Agent teams don't isolate teammates in worktrees, which are the separate git checkouts that let parallel sessions edit their own copies of files. Teammates (the coordinated sessions that a lead manages) do have ways to stay in step: they message each other directly, and they share a task list when they have the Task tools. Neither of those gives them separate files.

Hana's fix is to partition the work so that each teammate owns a different set of files. For example, one teammate takes the routing code, another the tests, and a third the documentation.